What happens to a JSON schema once it reaches the Claude API along with a request for Claude Sonnet 5.5? The API converts it into a compiled form called a grammar, then stores that grammar so that later requests can reuse it. This handling is known as grammar compilation and caching, and it belongs to the structured outputs feature. It describes every model whose version number is 5.5 or lower, Claude Fable 5.2 among them, and it also describes Claude Mythos Preview.